# Code Review: `SKILL.md` Frontmatter for a Custom Agent Skill

A developer is preparing a custom Agent Skill for upload to the Claude API. Such a Skill is bundled as a directory holding a `SKILL.md` file with `name` and `description` YAML frontmatter, along with any supporting scripts or resources. The submitted file sits at `financial_skill/SKILL.md` and begins like this:

```yaml
---
name: Claude_Financial Helper
description: ""
---
```

**Location: approved.** `SKILL.md` may be at the upload root or at the top of one enclosing folder, and `financial_skill/` is that one folder.

**`name`: change required.** Only lowercase letters, numbers, and hyphens are allowed, so the capitals, the underscore, and the space all have to go. Lowercasing to `claude-financial-helper` is not enough, because `claude` is a reserved word, as is `anthropic`. The field also has a maximum of 64 characters and cannot contain XML tags.

**`description`: change required.** It cannot be empty. It may run up to 1,024 characters and, like the name, must be free of XML tags.

The corrected frontmatter:

```yaml
---
name: financial-helper
description: Analyzes financial data and summarizes the results.
---
```

**On the readable title.** The author used capitals and a space to get a friendly label. The optional `display_name`, set when the Skill is created, suits that purpose: an explicit value such as "Financial Helper" may be up to 255 characters long and does not have to be unique within the workspace. When it is left out, the display name derives from the `name` in `SKILL.md`.